Worker processes for a crop-advice service come and go with the growing season's load, and the developer has been labelling them by hostname in a spreadsheet. What the team wants is one lasting name for "the advice worker" and a token proving it when the worker calls the Claude API.

SPIFFE, the CNCF workload identity standard, supplies the name. Each workload gets a stable identity URI shaped like `spiffe://<trust-domain>/<path>`. SPIRE, the open-source reference implementation, supplies the proof: through its Workload API it issues that identity on demand as a JWT-SVID.

A JWT-SVID is nothing exotic. It is an ordinary signed JSON Web Token (JWT) whose `sub` claim holds the SPIFFE ID. With Workload Identity Federation (WIF), the worker presents it to Anthropic's token-exchange endpoint, and a federation rule matches the SPIFFE ID.